A participant from an insurance company helped draft advice for the people who write the Model Context Protocol (MCP) specification. She sees it posted on GitHub, disagrees with one paragraph, and plans to say so whenever a formal vote is called.

Waiting could cost her the chance. The MCP Enterprise Interest Group (Enterprise IG) finalizes its recommendations to Working Groups through lazy consensus among participants, which means that silence counts as approval. A recommendation is posted on GitHub for a 7-day review period, and if no objections are raised it is considered approved. The facilitators then package approved recommendations and deliver them to the relevant Working Group or Interest Group.

She needs to raise her objection within those 7 days. Even after approval, the Enterprise IG's output is non-binding input.